`group_by[]`, which splits each time bucket of the legacy Claude Enterprise endpoint `GET /v1/organizations/analytics/usage_report` into rows per group, has a cap. Each bucket reports at most its top 100 groups. A group that falls beyond the cap has no row in that bucket, and no remainder row collects the missing usage. Grouped buckets are therefore not exhaustive when a dimension has more than 100 distinct values.